For a wedding-planning app, a developer pictures a chain of command: a planner agent hands catering to a food manager, who in turn hands desserts and drinks to assistants of its own.

A Claude Managed Agents (beta) multiagent session doesn't allow the second hand-off. Only the session's coordinator, the agent at the top, delegates. Delegation stops at a depth of 1, and anything deeper is a validation error: listing an agent that has its own `multiagent` field in the roster fails the create or update.

The design works once it is flattened. The planner becomes the coordinator, and the catering, dessert and drinks agents all go directly in its roster, the list of agents it can delegate to. None of them sets `multiagent`. Each delegated piece runs in its own thread, in parallel in the same container, and reports back to the planner.